A manufacturer's office network sends all outbound traffic through a proxy. Anders, the network administrator, has just moved Claude Desktop management to the company's web console, finds nowhere to enter the proxy address, and wonders whether the old device profile is now useless.

It still has a job. In Claude Desktop on third-party (3P) deployments, a device that is managed from the Enterprise Admin Console and also has an MDM (device management) profile keeps reading a few keys from that profile. The network proxy keys are an example, and the console can't set them. `egressProxyUrl` ("Proxy server URL") and `egressProxyPacUrl` ("Proxy auto-config (PAC) URL") carry no Admin Console badge.

Anders leaves the proxy setting in the MDM profile and manages the rest from the console. Only a few keys are read from the profile in this arrangement, and the Enterprise Admin Console guide lists them.